**How to prepare and submit work to Unstructured Transform**

These steps cover the practical requirements of Unstructured Transform, a Claude marketplace plugin that converts real-world documents into clean, structured, AI-ready data.

1. **Set up an account.** The plugin cannot be used without an Unstructured account, which is free. Its documentation is published at docs.unstructured.io/transform.

2. **Count the files.** A single request handles at most 10 files, so a larger set has to be spread over several requests.

3. **Check each file's size.** The limit is 50 MB, and it applies to every file individually.

4. **Submit the work as a job.** Unstructured Transform is asynchronous, which means that the work is handed over as a job and its results are collected separately.

5. **Download the results promptly.** Results are delivered out of band, that is, outside the conversation itself, through a download link. The link is short-lived. The marketplace listing gives the reason for this design: even large documents never overwhelm the conversation.

Six tools come with the plugin. The marketplace listing gives them in this alphabetical order:

- `check_job_status`
- `get_job_results`
- `request_file_upload_url`
- `start_extraction_job`
- `start_transform_job`
- `suggest_extraction_schema_for_file`

The word "job" appears in four of the six names, matching the asynchronous way in which the plugin takes work. The other two names refer to a file upload URL and to a suggested extraction schema.